**Which compaction limit a subagent follows when two are configured**

The smallest value wins when a Claude Code subagent has its own compaction threshold and a variable also defines one. Claude Code compares the subagent's frontmatter token count, the model's context window, and the variable's window, then applies whichever is lowest. In versions earlier than v2.1.312, the frontmatter count did nothing as long as the variable set the window. The frontmatter field is `autoCompactWindow`, and the variable is `CLAUDE_CODE_AUTO_COMPACT_WINDOW`.